Three questions are worth asking before a platform on Amazon Bedrock onboards an end customer to Enterprise Frontier Safeguards (EFS). Does the customer serve Claude to customers of their own? Only their internal use gets EFS, so they need two user profiles. Do they already have a user profile, the record identifying them to Anthropic, that they'll keep? Then that profile is marked as eligible and no new one is created. Are they buying API access from the platform? In that case their profile's access type is set to `passthrough`.